The held-away alts check in the `/pre-meeting` skill of Anthropic's Claude for Financial Advisors plugin reads an alternative investment platform and returns a count or the platform's own totals, not fund names. A custodian's positions can also include alternative investments, but those aren't held away, and the two can't be matched fund by fund. The skill tells Claude to mention the custodian's alternatives on the held-away alts line, cite both systems, and never add them to the check's figures. If no alts platform was read in the check, they are listed with the custodian's other holdings and cited to the custodian.